It is tempting to assume that a file which has expired in the Claude Files API is certain to be gone. Expiry offers no such promise: it is not a guaranteed-deletion control, even though messages referencing an expired file fail. A developer who sets `expiresInSeconds` on `$client->files->upload()` in the Anthropic PHP SDK (0.43.0 or later, no beta header) and plans to build data handling around it should first read File expiration at `https://platform.claude.com/docs/en/build-with-claude/files.md`.